**Q: About to push a new route to our Claude Enterprise MCP tunnel via Helm. We're already at the tunnel client limit and can't scale down. Anything to adjust?**

Yes, the rollout strategy. A new route or setting normally goes out through the procedure for applying a change to the tunnel stack. When a Helm install must run at the tunnel client limit, you also need to change the rollout strategy, which governs how such a change is deployed.

Installs managed with Argo CD or `kubectl apply`, including Kustomize, follow the Helm instructions wherever the tool has none of its own. Helm commands assume `values.yaml` and the name `mcp-tunnel`, so use your own install name if it differs.